**Our chatbot and our data pipeline use the same Claude API key. Surely the reports can still tell them apart?**

A shared key blends both projects' traffic in Usage and Cost Analytics reports. You can't attribute spend to the chatbot alone, and after cutting over to a cheaper setup you can't confirm what that change saved.

Separation has to come first. Give each project its own API key or workspace, then narrow reads with `api_key_ids[]` or `workspace_ids[]`. A Claude Enterprise organization can't split by key or workspace, so those reads don't apply there. Direct your optimization effort at what the audited project spends rather than at the organization-wide blend.